**How do I force a Cowork task to run locally? I'm on Max and can't find the toggle.**

You can't find it because it doesn't exist. On Pro, Max, and Ultra plans, Claude has no setting for choosing where a Cowork task runs. If your message box has no separate Chat and Cowork options, the two are combined, and in that setup any task you start in a conversation runs in the cloud. That holds on every device, so starting from Claude Desktop instead of a browser or the mobile app doesn't keep the task on your machine. When you need a new task that runs only on your computer, use Claude Code in the desktop app.